Partway through a Claude chat, a person may decide that a different model should handle the next message. There is no need to start a new chat, since the model can be changed at any point. The change takes hold from Claude's next response onward, and it's made in the model selector beside the send button.